Claude Sonnet 4.6 carries the lifecycle status "Active (legacy)" on Claude Platform. The model is still available, so applications that call it can keep doing so. It is no longer the current Sonnet model, however: that role belongs to Claude Sonnet 5.6, and Anthropic recommends that developers using Claude Sonnet 4.6 consider migrating to Claude Sonnet 5.6.